Teams that run marketing, sales and support in HubSpot can find a matching set of Agent Skills in the Claude marketplace. On the marketing side, the described coverage takes in audience segmentation, marketing email, campaigns and lifecycle stages. It also extends to the HubSpot CRM itself, workflows, sales pipelines, Service Hub tickets and revenue reporting. The plugin whose listing names all of these areas is called HubSpot Skills - Automations.app.